Henrik, a QA engineer, has spent an hour in one long Slack thread where Claude keeps saying it can't find the test automation code on GitHub. His admin has just confirmed that the repository appears in the channel's **Claude's access** table, and Henrik is ready to start digging into GitHub's side.

The next step in Claude Tag is simpler: start a new thread. A stale thread is one of the causes of this symptom, and a new thread picks up every configuration change, so it should be tested before anything further is checked. Henrik opens a new thread in the same channel and asks Claude to read a file from the repository, naming it. If the repository is granted, the read works there. If Claude still reports that the repository isn't available, the GitHub App installation is the next check.